**Can a delegated worker see the main chat or delegate further?**

A worker in Anthropic's Python orchestration mode example (Claude API) receives none of the main conversation's messages. It begins with its subtask prompt as the lone user message and a system prompt written for subagents. It is also not given the means to spawn more workers: its tools are bash, which the example runs unsandboxed, and `report_findings`, while the Workflow tool that triggers fan-out is left off.

```python
tools=[BASH_TOOL, REPORT_TOOL],
```

The function that sets up this fresh conversation is `run_subagent(model, prompt)`.